**"Zoom didn't render my card"**

"Zoom didn't render my card" is a complaint that the team-chat skill of the partner-built Zoom plugin for Claude addresses among its common pitfalls for the Chatbot API. The card in question is a message card, the card-like JSON structure used for Team Chat chatbot messages. According to the skill, many issues that look like this rendering failure are just an invalid JSON shape. Its advice is to validate the payload before sending it.